One thing to improve, together with an account of what changed, is the output of a daily recheck of the pages a site owner is watching. The recheck looks for AI crawlers that are blocked, for noindex tags and for weak answers. In "AEO Skills: AI Visibility Audit and Reports", made by Atlan for the Claude marketplace, the skill that does this is `daily-ai-visibility-report`.